The shared group in the `/pre-meeting` skill of Anthropic's Claude for Financial Advisors plugin is the set of figures that both the custodian and the portfolio platform report. It covers total account value, market value of securities, and cash and cash investments, per account and in total, with the as-of date. It includes top holdings by market value, with any flag that a price is stale or unavailable. It also has unrealized gain/loss per account and for each position with an unrealized loss, realized gain/loss for the review window split into short- and long-term, and completed deposits, withdrawals and distributions in the window, with large ones called out.